**Cache-read pricing on client-side fallback without handling tokens**

Outside server-side fallback, billing the cached prefix of a Claude Fable 5 to Claude Opus 4.8 retry at the cache-read rate depends on a `fallback_credit_token` and a beta header. A developer can skip that bookkeeping entirely. The refusal-fallback middleware in the Anthropic SDKs for Python, TypeScript, Go, Java and C# redeems the token and automatically includes `fallback-credit-2026-06-01` on each request it sends.